**I inherited a half-finished EFS rollout from a teammate. How do I verify where Safety Cases and Transcripts are set to be stored before we go live?**

Open the [Workspaces](https://platform.claude.com/settings/workspaces) page in the Claude Console and select the workspace that uses Enterprise Frontier Safeguards (EFS, in beta) on Claude Models on Google Cloud (Anthropic managed). Under **Data retention**, find **Cases, transcripts**. It should show your bucket, the one selected under **Safety Case and Transcript storage** when EFS was turned on.

If that item is missing, or it shows anything other than your bucket, contact your Anthropic account team before you send real traffic. Objects arriving in the bucket from test requests can't replace this check, because they are Sealed Safety Data and don't show that Transcripts or Safety Cases arrive.